In "How to integrate APIs seamlessly" (October 27, 2025), Anthropic states that each API vendor implements rate limiting differently. Some vendors count requests by user, others count by IP address, and some count by API key. The article says that teams building error handling manually pick up this knowledge through months of debugging specific failure patterns rather than through upfront design, so production experience accumulates slowly across multiple integrations.